A research editor's one-page company summary has spilled onto a second page. His first instinct is to make the type smaller and squeeze the margins.

The tear-sheet skill in the S&P Global plugin (GitHub repository anthropics/financial-services) handles overflow by removing content. Each audience's reference file specifies a default page length and a numbered cut order. The defaults, which a user can override, are 1 page for Equity Research and 1-2 pages for IB/M&A, Corp Dev and Sales/BD.

If the rendered document exceeds its target, the skill tells Claude to apply cuts in the specified order and not to shrink font sizes or margins below the template minimums. The cut order is a strict priority stack: section 1 on the list is cut completely before section 2 is touched. The editor can read the Equity Research reference file to see what goes first.